**The scope of passage deduplication in Claude search results**

Passage deduplication, which prints a repeated passage once in a search result given to Claude, operates inside a single result. Results returned in earlier turns of the conversation are left as they are, even if they hold the same text. The technique also has a skip condition: when repeats are a small share of input tokens, the change is not worth making in a Claude API application.